**Q: Half of our services use the Anthropic SDK and half call the Claude API directly over HTTP. Is linking Claude's spans to our own OpenTelemetry traces the same job in both?**

The goal is the same, but there are two methods, and the choice depends on whether the SDK makes the call.

Services on the Anthropic SDK make the call from inside one of their own spans. In Python that means placing it in a `with tracer.start_as_current_span(...)` block. Your span then contains the SDK span, which contains the Claude API span.

Services without the SDK, using raw HTTP or another client, inject the active span's trace context into the request headers themselves. In Python, `TraceContextTextMapPropagator().inject(headers)` does this by adding a `traceparent` header to the `headers` dict that the request sends.